`group_id` and `claude_artifact_id` are two fields of the `claude_artifact_organization_pin_updated` activity, which Anthropic's Compliance API returns from `GET /v1/compliance/activities` when a Claude artifact is pinned or unpinned among an organization's shared artifacts. `claude_artifact_id` is a string holding the tagged ID of the artifact that was pinned or unpinned. `group_id` is optional: it holds the tagged ID of the group the pin is for, and it is absent when the pin is for the whole organization.